**Does computer use have to be the only tool in the request?**

*I figured a toolset takes over the `tools` field, so I'd need a second API call for running commands or editing files.*

One request is enough. The computer use toolset is a single entry, `{"type": "computer_toolset_20260801"}`, in the Claude API `tools` array, and other tools go in that same array. The bash tool and the text editor tool can be listed next to it, and so can custom tool definitions that you write yourself.

One naming limit applies: no other tool in the request may be named `computer`. When calls come back, computer actions are the `tool_use` blocks that carry `"toolset_name": "computer"`, which lets your loop separate them from calls to the other tools.